**How do I read the long tail on Claude Code's invalid header error, and does it print my token?**

Everything after the second `·` describes the problem. Take this message:

```text
Invalid auth token · Fix external auth token · Invalid Authorization header value from ANTHROPIC_AUTH_TOKEN: it contains a line break at character 41 (120 characters on 2 lines).
```

It tells you the header (`Authorization`), the origin of the value (`ANTHROPIC_AUTH_TOKEN`), the fault (a line break), and where it sits. Positions start at one, so character 41 is the forty-first character of a value that has 120 characters on 2 lines. Your token isn't printed: Claude Code assembles the description from fixed phrases and character counts, so the value itself never appears in it.